Anton Osika, co-founder and CEO of Lovable, holds a working thesis that trust is the most underrated advantage in AI and that gaining it requires craft, care and obsession. On Anthropic's Problem Solvers page he also gave this advice: "My advice to founders working with Anthropic would be to dig into a partnership, ask for help, and spend time with the team. These are humans who really care."